**My PHP class already has `use StructuredOutputModelTrait;` in it. That should be enough for Claude to pick up the shape, shouldn't it?**

The trait is only half of it. For structured outputs (Claude replying with JSON that matches a schema), the Claude PHP SDK expects a class that implements the interface `Anthropic\Lib\Contracts\StructuredOutputModel` and also uses the trait `Anthropic\Lib\Concerns\StructuredOutputModelTrait`:

```php
use Anthropic\Lib\Concerns\StructuredOutputModelTrait;
use Anthropic\Lib\Contracts\StructuredOutputModel;

class TicketTriage implements StructuredOutputModel
{
    use StructuredOutputModelTrait;

    public string $category;
    public bool $needs_reply;
}
```

The shape itself comes from the PHP 8 property types. The SDK reads declarations like `public string $category` and `public bool $needs_reply`, derives a JSON schema from them, and transforms that schema. You send the class with `outputConfig: ['format' => TicketTriage::class]`.